A cookbook editor keeps long working documents and often needs to add one piece in the middle or remove another. She wonders whether Claude's tools reach inside a document or deal only with entire files.

In the Zoom Canvas listing on the Claude marketplace, two tools are named for blocks rather than files: `canvas_insert_block` and `canvas_delete_block`. Going by their names, one inserts a block and the other deletes one. They appear in the same tool list as file tools such as `canvas_create_file` and `canvas_delete_file`. The listing gives the block tools by name only, so it does not tell the editor what counts as a block. It does say that connecting Zoom Canvas to Claude lets users edit documents without leaving the conversation and preview updates right in the chat.